**Choosing CDN or npm for Zoom Cobrowse, according to the Zoom plugin**

*Question:* CDN vs npm for Zoom Cobrowse. We host our own agent experience, so that should factor into the decision, right?

*Answer:* Yes. Whether you host your own agent experience is one of three factors listed by the Cobrowse SDK skill of the Zoom plugin, the partner-built Claude plugin in Anthropic's knowledge-work-plugins repository. Its Distribution Methods page says to choose between a CDN (content delivery network) integration and an npm package integration based on:

- how much UI control you need,
- whether you host your own agent experience,
- your deployment and CSP (Content Security Policy) constraints.

Hosting your own agent experience therefore answers one of the three points, and UI control and deployment and CSP constraints still need weighing. That page names the factors without saying which method each one favors.